A facilities coordinator at a growing law office has just fitted out a new conference space. She wants a script that shows every meeting room already registered in Zoom, then registers the new one.

The partner-built Zoom plugin for Claude, in the `anthropics/knowledge-work-plugins` repository, keeps an endpoint inventory for this at `partner-built/zoom-plugin/skills/rest-api/references/rooms.md`. It lists the core Zoom Rooms endpoints relative to the base URL `https://api.zoom.us/v2`. One path handles both of her tasks, and the HTTP method picks the action:

```
GET  https://api.zoom.us/v2/rooms    # List Zoom Rooms (listZoomRooms)
POST https://api.zoom.us/v2/rooms    # Add a Zoom Room (addARoom)
```

She calls `GET /rooms` first to see what exists, then `POST /rooms` to add the new room. The names in parentheses are operation IDs. Scopes are defined per operation, so she checks the Zoom API Hub page for each one before building.